A crane rental company's sync job wraps every Claude data pull in one rule: on any access failure, wait and try again. It loops all night and never recovers.

The job calls the Compliance API on Claude Platform, where the HTTP status says what is wrong with the key:

- **401:** a Compliance Access Key (`sk-ant-api01-...`) or Admin API key (`sk-ant-admin01-...`) was sent but does not authenticate. Re-enable or replace it, then resend.
- **403:** the key is valid but carries no scope (a named permission) that the endpoint accepts. Create a key with the missing scope, or use the right key type.
- **404, Request not authenticated:** the request had no key, or a key of another type. This holds on every endpoint except organization settings and Security posture.

Resending an unchanged request fixes neither a 401 nor a 403, so the developer branches on status and `error.type` and drops the blind retry.